**Anthropic's Claude Tag webinar: does it show the thing running? What gets demoed?**

It does. "How Anthropic works with Claude Tag in Slack", an on-demand webinar from Anthropic, includes a live demo of how Claude Tag, the @Claude used in Slack, works in practice. Three things are shown. The first is tagging Claude in a thread. The second is ambient triage. The third is long-running tasks that hand back when they are done. The session is presented by people who built and use Claude Tag at Anthropic.